**Incident review: a thinking budget sent to Claude Opus 5.6**

*Background.* In this example, a team's application on the Claude API changed two things in one release. It moved from Claude Opus 4.6 to Claude Opus 5.6, and it moved from extended thinking to adaptive thinking. Extended thinking is the deprecated setting for earlier Claude models: the request sets `thinking.type` to `"enabled"` and fixes the thinking budget with `budget_tokens`. Adaptive thinking uses the type `"adaptive"`, and its depth comes from `output_config.effort`.

*What happened.* One evaluation score came in below the earlier result. An engineer put the old `"enabled"` setting and its budget back into the configuration but left the model as Claude Opus 5.6. Those requests came back with a 400 error.

*Cause.* Claude 4.7 and later models, including Claude Opus 5.6, reject `"enabled"`. The move to adaptive thinking on them goes in one direction only, so a restored `budget_tokens` value cannot repair a regression there.

*Why the fix looked plausible.* The same edit works on Claude Opus 4.6 and Claude Sonnet 4.6. Both models take `"adaptive"` as well as the deprecated `"enabled"`, so an application that stays on them can adopt adaptive thinking and keep the budget as a fallback. The team gave up that fallback when it changed the model.

*Follow-up actions.*

1. Return the Claude Opus 5.6 requests to `"adaptive"` and compare effort levels on the team's own evaluations. The old budget should not be translated into a level.
2. Look for responses whose `stop_reason` is `max_tokens`. If there are any, raise `max_tokens` or lower the effort level.
3. Before moving traffic, run a sample of real requests and compare answer quality, latency, and `usage.output_tokens_details.thinking_tokens` with the earlier results.